Lucía asked for ideas to rescue a wobbly account and ended up staring at a list of fourteen. She is a solo account manager at a design-tools startup with time for perhaps a couple of moves before Friday, so the list went untouched.

When prompting Claude Cowork, she should say how many items she wants. In an account health request, a phrase such as "the two actions to take this week" sets both a count and a time frame. That keeps Cowork's output to what Lucía will actually do, and away from a backlog of everything that could conceivably help. Her prompt can ask for the red, yellow or green status with its reason, and end like this:

```
then the two actions to take this week.
```